Two servers handle the tenant chat for a property-management company, and tenants get errors whenever a conversation hops from one to the other. The newer server lists backup models in its Claude API requests; the older one was never updated. The conversations run on message threads, a Messages API beta (header `message-threads-2026-08-12` on every request) that keeps the history on the server so that later requests send only new messages.

The error is a 400 `thread_fingerprint_mismatch`, and server-side `fallbacks` is the cause. On the Claude API, a thread carries that field on every request or on none. Adding it midway fails, and dropping it midway fails too. The two servers don't need identical values, since the value may change from request to request, but both must send the field or both must omit it. A conversation that has to switch between those states needs a new thread.